`syncClaudeAiSkills` and `syncClaudeAiPlugins` are Claude Code managed settings that, set to `false`, stop terminal sessions from downloading the skills or the plugins developers enable on claude.ai. Each key covers one kind, and both let the organization keep its **Plugins and skills** setting on claude.ai turned on. Turning that claude.ai setting off stops both syncs, and on v2.1.273 or later Claude Code also removes the ones it already synced. This example stops skills only:

```json
{
  "syncClaudeAiSkills": false
}
```